**Q: We reran an NCR after `root-cause-capa` had already added its 8D work. I assume the second `ncr-writeup` run either made a duplicate row or wiped the 8D data?**

Neither should happen. In the Claude for Manufacturing plugin, `ncr-writeup` follows the rule "One NCR, one row" for the Quality Register, the site's list of nonconformance reports (NCRs). The skill tells Claude to read the existing row first, if there is one, and carry forward every field that `ncr-writeup` does not own. A second run on the same NCR therefore overwrites its row and keeps the 8D fields that the `root-cause-capa` skill wrote.

With the row built, Claude is to `set` it, `list` the collection, compute the register in code and publish it.